**Incognito chats in the unified Claude experience**

Incognito chats keep working in the unified Claude experience, with one restriction: Claude can't create files or run code inside them. The unified experience is the one where chat and Claude Cowork share a conversation. Pro, Max, and Ultra plans offer it on web, desktop, and mobile, and Team and Enterprise plans offer it where **Chat and Cowork unified** is turned on.